# Proactive throttling in the Zoom plugin's rate-limiting guide

The partner-built Zoom plugin in Anthropic's knowledge-work-plugins GitHub repository has a rest-api skill with a guide to Zoom API rate limits. The guide's Strategy 2, "Proactive Throttling", monitors the remaining quota and slows down before a limit is hit. According to the guide, Zoom's limits apply per account and are shared by all users and apps on it. One app can therefore receive a 429 (Too Many Requests) on its first call of the day because another app has used the quota.

```javascript
async function throttledRequest(url, options) {
  const response = await fetch(url, options);

  const remaining = parseInt(response.headers.get('X-RateLimit-Remaining') || '999');
  const limit = parseInt(response.headers.get('X-RateLimit-Limit') || '999');
  const category = response.headers.get('X-RateLimit-Category');

  // Proactive throttling when under 10% quota
  if (remaining < limit * 0.1) {
    const resetTs = response.headers.get('X-RateLimit-Reset');
    if (resetTs) {
      const waitMs = (parseInt(resetTs) * 1000) - Date.now();
      if (waitMs > 0 && waitMs < 10000) {
        console.warn(`[${category}] ${remaining}/${limit} remaining — throttling ${waitMs}ms`);
        await sleep(waitMs);
      }
    } else {
      await sleep(1000);
    }
  }

  return response;
}
```

Three headers are read from every response: the requests remaining, the maximum for the current window, and the category (Light, Medium, Heavy or Resource-intensive). A missing remaining or limit header falls back to 999.

Throttling begins when fewer than 10% of requests remain. `X-RateLimit-Reset` is the Unix timestamp at which the per-second limit resets, so the function multiplies it by 1000 and subtracts the current time. It sleeps for that interval only when the result is above zero and below 10,000 ms. Without a reset header it pauses for 1,000 ms. `sleep` is the guide's helper that resolves a promise after the given milliseconds.

When the observed limits differ from the documented ones, the guide says to check whether the account is Free, Pro or Business+.